A junior developer is writing an alert for when his team's nightly agent halts. He hoped to copy a message or a code number out of the failure and paste it into the alert text.

The documented schema of the Anthropic Terraform provider's `anthropic_beta_deployment` data source gives him no such field. A deployment is a configured instance of an agent, and `paused_reason.error.error` holds the failed run's error when it is paused for an error. That attribute has 14 variants, such as `agent_archived_error` and `unknown_error`, and none of them lists any nested attributes. The schema documents each variant by name only. He therefore stops his attribute path at the variant, as in `paused_reason.error.error.agent_archived_error`, and writes the alert wording himself for each variant name.